**Two of our smallest customers want Enterprise Frontier Safeguards. Could they share a single Amazon Bedrock project so we have less to manage?**

They each need their own. When your company offers Enterprise Frontier Safeguards (EFS) as a platform on Amazon Bedrock, every end customer who uses EFS is isolated in a separate Bedrock project in your AWS account, and you link that project to a separate user profile.

The user profile is the record that identifies the end customer to Anthropic. The one-to-one pairing of project and profile is what lets Anthropic isolate an issue with one end customer from the others. For your two customers, that means two projects and two user profiles.